**Q: On Windows, do I write Claude Code permission paths with `C:\` and backslashes? I want to deny reading `.env` files.**

Use POSIX-style paths. Before matching permission rules on Windows, Claude Code normalizes paths to POSIX form, so `C:\Users\alice` becomes `/c/Users/alice`. Since `//` marks an absolute path in `Read` and `Edit` rules, the drive letter follows two slashes.

For `.env` files anywhere on the C drive, the pattern is `//c/**/.env`:

```json
{
  "permissions": {
    "deny": ["Read(//c/**/.env)"]
  }
}
```

If your files are spread over more than one drive, leave out the drive letter. The pattern `//**/.env`, written as `Read(//**/.env)`, matches `.env` files across all drives.